**Questions and Answers on Narrowly Listed Zoom Scopes**

These answers follow the Zoom plugin for Claude in Anthropic's knowledge-work-plugins repository. Its file `skills/oauth/references/granular-scopes.md` matches Zoom API endpoints to granular OAuth scopes, the permission strings for specific endpoints, and credits developers.zoom.us/docs/integrations/oauth-scopes-granular/.

*How many scopes are listed for Zoom Auto Dialer?*
One. Under Prospect Management, the reference shows `zoom_auto_dialer:update:prospects:admin`, with no plain or `:master` counterpart.

*Does the v2 invoice download need its own scope?*
No. Download an invoice file (v2) is listed with `billing:read:download_invoice_file:master`, the same scope as the endpoint named Download an invoice file.

*Is that scope also the one for subaccount invoice reports?*
It is not. Download subaccounts' billing invoice reports has a separate scope, `billing:read:download_invoice_reports:master`.

*What deletes such a report?*
Delete subaccounts' billing invoice report uses `billing:delete:invoice_report:master`. The name is singular here, while the download scope ends in the plural `invoice_reports`.

*Which scope covers upcoming renewals?*
List upcoming renewal accounts is paired with `billing:read:list_upcoming_renewal_accounts:master`.

*Is there an `:admin` scope for changing billing information?*
The reference lists none. Update billing information appears only as `billing:update:billing_information:master`. Reading is different: Get billing information has both `billing:read:billing_information:master` and `billing:read:billing_information:admin`.

*Do the download, delete and renewal endpoints above have `:admin` forms?*
None is listed. Both invoice file downloads, both report endpoints and the renewal listing are master-only.